**Q: My understanding is that the test suite for the `ant` CLI talks to a mock server, and that I usually don't need to launch it myself. Have I got that right?**

You have. Tests in anthropics/anthropic-cli, the repository for the `ant` Claude Platform CLI, run against a mock server that is set up from the OpenAPI spec. You start the tests with:

```sh
$ ./scripts/test
```

According to the repository's CONTRIBUTING.md file, "Most of the time the test script manages the mock server for you". Note the qualifier "most of the time": the guide describes this as the usual behavior of `./scripts/test` and does not promise it for every case.